Priya runs data pipelines for a market research firm. She had already created her credential in her Claude Console account and pasted it into her project's settings, yet she still could not say whether her code would reach Claude when the nightly job ran.

Holding an API key is only the first step of checking connectivity to the Claude API. The second step is to put it to use: she makes a test request to the Claude API with her API key. The key must be valid, since requests to the API require one. If she does not want to compose the request herself, Anthropic's Getting started documentation includes an example to refer to.

After sending it, Priya confirms that the test request succeeded. That check can include examining the response status code, the response body and any error messages that come back.